**Glossary of ID prefixes around Compliance API file endpoints**

Claude Platform's Compliance API has two groups of endpoints for chat files: the *file endpoints* under `/v1/compliance/apps/chats/files/*` and the *generated-file endpoints* under `/v1/compliance/apps/chats/generated-files/*`. A chat message lists IDs in a `files` array and a `generated_files` array. The entries below say how each prefix is treated.

**`claude_gen_file_...`** is one of the two ID forms found in `generated_files`. The generated-file endpoints return its content and metadata. The file endpoints reject it with a 400 `invalid_request_error` whose message starts `Invalid claude_file_id format`. A file with this ID cannot be deleted individually.

**`claude_file_...`** is the other form that `generated_files` can hold. When it comes from that array, both groups accept it, and the generated-file endpoints are where to send it for content or metadata. To delete a generated file with this form of ID, follow the procedure titled "Content that remains after a delete".

**`claude_proj_file_...`** identifies a project file. The file endpoints accept it, along with the other project file IDs and the IDs in a message's `files` array.

**`claude_chat_...`** is not a form the generated-file endpoints take. Placing it in one of their paths returns a 400 whose message starts `Invalid claude_gen_file_id format` and repeats the value, for example `'claude_chat_01H5CWunD7RpVJ5bHa8RCkja'`.

For reading, a client needs no prefix check on `generated_files`, because the generated-file endpoints accept every ID in that array. For deleting a generated file, the client has to inspect the prefix, since the two forms lead to different outcomes.